# Worked example: replacing a shared credential on a Claude Team plan

An Owner on a Claude Team plan added an internal tool's remote MCP (Model Context Protocol) server as a custom connector, with one key that everyone in the organization uses. The tool has issued a new key.

**Removing the old connector.** A connector's request headers and OAuth credentials can't be edited after it is added, so the Owner starts over. In **Organization settings > Connectors**, she opens the three-dot menu on the connector's row, selects the removal option (worded, for example, **Remove from your team** or **Remove from your organization**), and confirms. The connector disappears for the whole organization. On an Enterprise plan, a member whose custom role includes managing the organization's libraries could have done this as well.

**Entering the new key.** Her **Add custom connector** dialog has a **Send as** setting. The server takes bearer tokens, so she chooses **Authorization: Bearer** and pastes only the key, since that option adds `Bearer ` for her. Had the server used Basic authentication, she would choose **Authorization (no prefix)**. In a dialog with **Request headers**, the Basic value for `Authorization` is `Basic ` followed by the base64-encoded credentials.

**An extra header is refused.** She also enters a custom header name that the tool uses, and Claude rejects the save with an error. Anthropic reviews and approves each custom header name before Claude sends it to a third-party server, which keeps connectors from sending arbitrary names. She contacts Claude support to request approval.

Any members who signed in to the old connector have to reconnect to the new one.